**Q: I'm new to Claude Code and spent ages writing a really long prompt, then got `API Error: No response from API`. Do I have to paste the whole thing in again?**

No. Your original message is still in the conversation, so you can simply type:

```text
try again
```

The error means Claude Code's streaming request received no response headers in time, on the first attempt or on the retry, so the first step is to send the message again. Typing `try again` does that without re-pasting a long prompt. If the same error comes back repeatedly, treat it as a network or proxy problem and look at the connection between your machine and the API.